**Catching broken JSON and over-granted tools in claude-for-legal**

Two problems get their own pre-PR checks in `claude-for-legal`, beyond schema validation: a JSON file that does not parse, and a cookbook orchestrator that is granted more tools than it should have. For the first, a one-line Python command opens each JSON file recursively and passes it to `json.load`:

```bash
python3 -c "import json,glob; [json.load(open(f)) for f in glob.glob('**/*.json', recursive=True)]"
```

For the second, contributors run the cookbook tool-scope lint with `python3 scripts/lint-tool-scope.py`.